Ravi is writing a thin HTTP wrapper around the Claude API and wants to know which headers to set when listing dreams, so he can stop copying a long header block from an unrelated project.

The beta List Dreams endpoint, `GET /v1/dreams`, accepts three optional headers: `anthropic-version`, `anthropic-beta` and `anthropic-workspace-id`. The documented example requests set the version to `2026-10-21` and the beta header to `dreaming-2026-04-21`, the beta identifier used for dreams:

```bash
curl https://api.anthropic.com/v1/dreams \
    -H 'anthropic-version: 2026-10-21' \
    -H 'anthropic-beta: dreaming-2026-04-21' \
    -H "Authorization: Bearer $ANTHROPIC_API_KEY"
```

The Claude Platform on AWS example additionally sends `anthropic-workspace-id` with the workspace's ID, so Ravi's wrapper should let callers supply it.